A team that accepts paying as much as twice its current per-task total for a faster Claude application picks "Up to double today's cost" in the `/claude-api latency-optimize` workflow. When speed outranks price entirely, the matching choice is "No cost limit". Holding the per-task total at today's level or lower is "No extra cost", which is also what applies by default. Those are the workflow's three cost limits, and relaxing the chosen one is always the developer's decision.